Results from a side-by-side test look suspiciously alike. A developer comparing three Claude Opus releases for a chemistry-homework explainer labeled the columns 5, 5.5 and 5.6, but a shortcut in the script sent all three to one model ID.

On the Claude API, the Opus 5 line consists of three separate models, each with an ID of its own. The Python mapping for the test is:

```python
OPUS_5_LINE = {
    "opus 5": "claude-opus-5",
    "opus 5.5": "claude-opus-5-5",
    "opus 5.6": "claude-opus-5-6",
}
```

`claude-opus-5` names Claude Opus 5 specifically, so it cannot stand in for Claude Opus 5.5 or Claude Opus 5.6. If a colleague later asks for just "opus" with no number, the match is `claude-opus-5-6`. All three strings should be copied exactly, because an incorrect ID causes an API error.